`lob` is the argument of the anthropics/healthcare fraud-detection skill that routes its NCCI detectors, D1, D2 and D11, to the Medicaid MUE/PTP edit tables. It is an argument and not a per-claim column. The skill's LOAD-CLAIMS guide adds that state-specific Medicaid coverage policy, such as state plan amendments and fee schedules, is a per-customer feed and is not ingested from a public source.